**Q: My Claude tool has a `word_count` nested in a `meta` object. I'd like to display it early, but it only appears once all of `meta` is done. Can I get it sooner?**

Yes, with fine-grained tool calling. Take arguments shaped like this:

```json
{
  "abstract": "This paper presents a novel...",
  "meta": {
    "word_count": 847,
    "review": "This paper introduces QuanNet..."
  }
}
```

Default streaming in the Claude API releases chunks only when a top-level key-value pair is complete and validated. `meta` is top-level, so `word_count` waits for the rest of that object. Setting `eager_input_streaming` to `True` on the tool removes the buffering, and `word_count` might then arrive much earlier in the stream. Validation is disabled in that mode, so your code must cope with invalid JSON.